**I opened the sales plugin's `.mcp.json` and the Gmail entry has no URL. How am I supposed to connect it?**

Use Claude's connector settings. In the sales plugin from Anthropic's knowledge-work-plugins repository, `.mcp.json` is the file that pre-configures specific MCP servers, the connectors that link the plugin to outside tools. Three entries in it are listed without a URL: Google Calendar, Gmail and Google Drive. The plugin's `CONNECTORS.md` notes this and tells users to connect those three in Claude's connector settings. All three count as included servers, for the calendar, email, and docs and knowledge base categories respectively.